**Path parameters of Retrieve a Credential (Claude API, beta)**

The Retrieve a Credential endpoint of the Claude API has two path parameters, and both are strings. `vault_id` identifies the vault that contains the credential. `credential_id` is the unique identifier of the credential to retrieve. They fill the placeholders in this beta path, with the vault first:

```
GET /v1/vaults/{vault_id}/credentials/{credential_id}
```